**`RequestMetaObject` in SEP-2575**

`RequestMetaObject` is the shape of a request's `_meta` in the Model Context Protocol (MCP) proposal SEP-2575 (created 2025-06-18). It carries, on every request, fields that used to live in the initialization handshake. Protocol version, client info and client capabilities are required; log level is optional, and the optional `progressToken` remains.

```ts
export interface RequestMetaObject extends MetaObject {
  progressToken?: ProgressToken;
  "io.modelcontextprotocol/protocolVersion": string;
  "io.modelcontextprotocol/clientInfo": Implementation;
  "io.modelcontextprotocol/clientCapabilities": ClientCapabilities;
  "io.modelcontextprotocol/logLevel"?: LoggingLevel;
}
```

The proposal is a historical record, and the current MCP specification governs.